**Bash tool: ZDR eligible, with a caveat**

The bash tool on Claude Platform (current version `bash_20250124`) is marked eligible for zero data retention, or ZDR. It is a client-side tool run in the developer's environment: Claude requests shell commands and the developer's application executes them. The eligibility comes with one stated exception, which is that restrictions apply to Covered Models.